**How to bring Claude Code onto a legacy codebase, following Brendan MacLean's method**

Brendan MacLean is principal developer of Skyline, the open source protein analysis software of the University of Washington's MacCoss Lab. These steps follow what he drew from 17 years of onboarding developers and more than a year of treating Claude Code the same way.

1. **Choose a contained project.** Nobody gives a new hire a 700,000-line codebase and expects results on the first day. MacLean found that building context with Claude works the same way, so the first task should be limited in scope.

2. **Walk through it and record the context.** MacLean describes "explaining enough to achieve a successful limited project and produce improved context for the next iteration."

3. **Turn domain knowledge into skills.** Skills are an open format for giving agents capabilities and expertise. MacLean recommends investing in a library of them, so that any Claude instance can load what the team knows.

4. **Give debugging its own skill.** MacLean's debugging skill is designed to move Claude out of what he calls "guess and test" mode and toward root cause analysis before any fix is attempted. Its description states the trigger explicitly:

```
ALWAYS load when investigating bugs, failures, or unexpected behavior.
```

5. **Connect real data where it is needed.** MCP integrations give Claude access to a project's data. MacLean advises building them for things such as test results, exception reports and support threads.

6. **Widen the scope.** As understanding grows, the work that is handed over can expand, as it would for a trainee developer.